The example table for the clinical-note-extract skill, in Anthropic's anthropics/healthcare repository, shows findings where only the `temporality` axis leaves its default. "Monitor for GI bleed.", "Rule out PE." and "for DVT prophylaxis" are all coded with presence `present`, temporality `hypothetical` and experiencer `patient`. "History of DVT in 2018." is coded `present`, `historical`, `patient`. The defaults for the three assertion axes are `present`, `current` and `patient`.